Pre-configured OAuth credentials let Claude Code sign in to a Model Context Protocol (MCP) server through an app you registered yourself. Setup has three steps:

1. Create an app in the server's developer portal and note its client ID and client secret. If the form asks for a redirect URI, pick any available port and enter `http://localhost:PORT/callback`.
2. Add the server with those credentials, setting the callback port to the port in that URI. If the server was already added, run `claude mcp remove <name>` first.
3. Run `/mcp` and follow the browser login flow.